**Writing less code for Claude tool calls**

A hand-built tool workflow on the Claude Messages API has to check for the `tool_use` stop reason, run each tool that Claude calls, append the results to the conversation, and send another request. Developers who would prefer not to maintain that code can let the SDK do it. Looping, result formatting and retries are all managed by the SDK's tool runner, which suits most use cases with far fewer lines, although async tools fall outside what it supports.